Months ago, a graduate student on the Pro plan put a cap on what he would spend beyond his subscription. Tonight he has reached that cap in Claude Code while finishing analysis scripts, even though he still has usage credits, which let a subscriber work past the plan's usage limit.

What stands in his way is the spend limit, and he can change it from Claude Code. In the terminal he runs:

```text
/rate-limit-options
```

The command lets him raise the spend limit or remove it. This applies on Pro, Max, and Ultra plans, when the spend limit has been reached and usage credits remain. The server can reject the change, a case covered under the error "Could not update your spend limit."